**How to add a feature to a Zoom Windows Meeting SDK app**

These steps follow the "Universal Formula" in the architecture guide of the partner-built Zoom plugin, found in Anthropic's knowledge-work-plugins GitHub repository. The guide is based on SDK v6.7.2.26830 and claims that the formula works for all 35+ controllers. A controller is the interface for one feature's methods, and an event interface declares the callbacks for that feature.

To pick a feature, browse `SDK/x64/h/meeting_service_interface.h`, where lines 1103-1314 show all available controllers. The feature's own header is in `SDK/x64/h/meeting_service_components/`.

1. Read the header and locate `I[Feature]Controller` and `I[Feature]Event`.
2. Write a listener class that inherits `I[Feature]Event` and implements all of its methods.
3. Fetch the controller with `meetingService->Get[Feature]Controller()`.
4. Attach the listener with `controller->SetEvent(new YourListener())`.
5. Call the controller's methods.

Step 3 can yield `nullptr`. The guide attributes this to a feature that the SDK app type or the meeting state does not offer. Its remedies are to check for `MEETING_STATUS_INMEETING`, to verify the app's permissions in Zoom Marketplace, and to remember that certain controllers are limited to hosts and co-hosts.

At step 5, a method may hand back an `IList<T>` collection. Such a list is read by index: `GetCount()` gives its size and `GetItem(i)` gives one element. The participants controller returns user IDs this way:

```cpp
IMeetingParticipantsController* participantsCtrl = meetingService->GetMeetingParticipantsController();
participantsCtrl->SetEvent(new ParticipantsEventListener());

IList<unsigned int>* participantList = participantsCtrl->GetParticipantsList();
int count = participantList->GetCount();
for (int i = 0; i < count; i++) {
    unsigned int userId = participantList->GetItem(i);
    // Use userId...
}
```